`workspace_id` is a field on the platform agent deployment and agent session activities in the Claude API's compliance activity feed, `GET /v1/compliance/activities`. Its type is an optional string or null, so an activity can carry a workspace value, carry null, or leave the field out. This applies to types such as `platform_agent_deployment_created` and `platform_agent_session_archived`. By contrast, `deployment_id` on deployment activities and `session_id` on session activities are required strings.